The content endpoints of Anthropic's Compliance API cover chats, files, projects, project attachments, and transcripts of both local sessions (run on users' machines) and remote sessions (run in the cloud). All of these serve Claude Enterprise data only. The Activity Feed has a different scope: it surfaces administrative and resource events from across the whole organization.